In a Claude Messages API request, `cache_control` is attached to the block where reusable material ends, and prompt caching treats everything up to that block as a prefix that later requests can resume from. The layout that suits it puts static content first: tool definitions, system instructions, context and examples. The material that varies follows the marked block. In this JSON request body, the system text is the stable part:

```json
{
  "model": "claude-opus-5-6",
  "max_tokens": 1024,
  "system": [
    {
      "type": "text",
      "text": "You answer questions about the product manual below. ...",
      "cache_control": { "type": "ephemeral" }
    }
  ],
  "messages": [{ "role": "user", "content": "How do I reset the device?" }]
}
```